**`not_evaluated` versus `not_applicable`**

`not_evaluated` means a read failed: the Claude Compliance API could not read the control's setting, or another setting that decides whether the control applies. `not_applicable` is a definite answer that the control does not apply to this organization. In Security posture results both carry the `rating` `descriptive`. The `status` `descriptive` itself belongs to information-only controls, which are reported without being rated, and the response never shows an attestation on them, whatever its value.